The API that your code calls tells you which Amazon Bedrock endpoint it needs for Claude. Code that uses `InvokeModel` or `Converse` belongs on `bedrock-runtime`, which is covered under the name Claude on Amazon Bedrock. Code that sends Messages API requests, in the same shape as the Claude API, belongs on `bedrock-mantle`, the endpoint behind Claude in Amazon Bedrock.